**Q: Zoom plugin's Windows Video SDK cloud recording example: does it call stop unconditionally when leaving a session?**

No. In that example, from the partner-built Zoom plugin in anthropics/knowledge-work-plugins, both ends are guarded. The delegate (the class deriving from `IZoomVideoSDKDelegate` that receives SDK callbacks) holds a `RecordingManager`, the example's wrapper for recording calls. Its `onSessionLeave()` override calls `StopRecording()` only if `IsRecording()` is true. Likewise, `onSessionJoin()` starts a recording only if `CanStartRecording()` succeeds.

```cpp
void onSessionJoin() override {
    // Start recording when session begins
    if (m_recordingManager->CanStartRecording()) {
        m_recordingManager->StartRecording();
    }
}

void onSessionLeave() override {
    // Stop recording before leaving
    if (m_recordingManager->IsRecording()) {
        m_recordingManager->StopRecording();
    }
}
```